**Q: What does the long reference loop for custom tools actually buy me over the simple one? Claude Managed Agents, Python SDK.**

It closes every gap in the simple streaming loop, which is the version that reads one `client.beta.sessions.events.stream(session.id)` stream and acts on each call's `evaluated_permission`. There are five such gaps: a stream that drops, a process that restarts, a tool that raises an error, a send that fails, and an interrupt that closes a call before its tool starts.

The simple loop has no handling for the first two, stops on the next two, and still runs the tool in the last case. The reference custom tool loop, built on `AsyncAnthropic` and the beta sessions API, handles all five.